**Using the browser a person is already signed in to**

Some web work depends on sites where the user is already signed in through Google Chrome or Microsoft Edge. For Claude to open and work in tabs of that same browser during a task or Code session, Claude Desktop on third-party (3P) relies on Anthropic's extension, Claude in Chrome. Enabling it doesn't change where inference happens: the organization's inference provider still receives the model requests. Only 3P organizations that the Enterprise Admin Console manages can use it.